Finding where a broker's or administrator's statement disagrees with an investment firm's internal numbers is a comparison that can be given to Claude. Every discrepancy found comes with a citation to its page. Anthropic includes this statement check among the middle-office operations use cases in its guide "The AI Investment Firm", which counts statement checks as routine work for agents.